Helen manages legal operations for a hotel group. Her inbox holds a stack of inbound NDAs, and she has two separate needs: deciding which ones deserve a lawyer's time, and getting a review that walks through her team's own positions. She isn't sure one tool covers both.

Claude handles them with two different skills, a skill being a saved way of doing one task. The Legal plugin's `/triage-nda` sorts an NDA by how much review it needs, classifying it as GREEN (likely standard), YELLOW (counsel review), or RED (full legal review). A skill Helen saves herself, such as `nda-first-review`, runs her playbook's steps. Once the Legal plugin is added, she types `/triage-nda` in any chat to sort a draft, and `/nda-first-review` in her NDA playbook project for the review against her positions.